`skill-manager` is a reference skill that the Legal Builder Hub's `uninstall` skill relies on in Anthropic's claude-for-legal repository. It holds the detailed uninstall, disable and re-enable workflows. The `uninstall` skill tells Claude to load `skill-manager` before doing substantive work and then to run its `uninstall` workflow against the skill that the user named.